When API failures or refusals in Claude Code need to be traced to a particular skill, plugin, agent or MCP server, the OpenTelemetry events carry that attribution, subject to redaction. MCP attribution uses `mcp_server.name` and `mcp_tool.name`, while `skill.name`, `plugin.name`, `marketplace.name` and `agent.name` cover the rest. All six are defined on `claude_code.api_error`, the event for failed requests, and on `claude_code.api_refusal`, the event for responses that stop with a refusal.